**Our HANA database has been sluggish and sessions sometimes seem to hang. Does the SAP HANA CLI plugin give Claude anything for diagnosing that?**

Two of its categories apply. Performance monitoring in the SAP HANA CLI plugin for Claude Code covers expensive statements, memory usage, blocking sessions and deadlocks. For a slow system, "Show me the most expensive SQL statements" is one of the example requests in the plugin's listing, and the blocking-session and deadlock tools fit the hanging sessions you describe. System administration is the second category, with health checks, diagnostics and INI configuration. The listing's example "Check system health and memory usage" draws on topics from both areas.